`server.trustedCA.configMapName` is the value in the server values file of a Kubernetes install of self-hosted Claude Managed Agents that names the ConfigMap holding a trusted private certificate authority's certificate. It matters when your own authority signed a Model Context Protocol (MCP) host's certificate. If the value is already set, add the authority's certificate to that ConfigMap's `ca.pem`. Otherwise, set it to `cma-trusted-ca` and create the ConfigMap:

```bash
kubectl -n cma-server create configmap cma-trusted-ca --from-file=ca.pem
```